On her first week at a payer, an intake coordinator tries to jump straight to producing a decision letter for a request that nobody has assessed yet. Instead of a letter, she sees this message: "Assessment not found - Please complete Subskill 1 first."

The message comes from the Decision & Notification subskill of the Prior Authorization Review Skill, in Anthropic's anthropics/healthcare repository. This subskill requires one file, `waypoints/assessment.json`, the consolidated assessment from Subskill 1. It needs no tools, because it only generates documents. It loads the file like this:

```python
with open('waypoints/assessment.json', 'r') as f:
    assessment = json.load(f)
```

Claude is told to verify three things: the file exists, it has a recommendation field, and clinical data is available. If these are missing, Claude is to display the error and exit the subskill. The coordinator needs to complete Subskill 1 and then return.